**Pre-flight checks for a workspace rate limit update**

Run through these checks before sending a change with the Claude Rate Limits API. The call needs Admin API credentials.

**Platform.** Stop here on Claude Platform on AWS, where setting workspace rate limits is not available.

**Target.** The request is `POST /v1/organizations/workspaces/{workspace_id}/rate_limits/{rate_limit_id}`. It reaches exactly one rate limit group in one workspace, so split a wider plan into several requests.

**Array.** Confirm that `limits` holds at least one `{type, value}` entry and that no limiter type occurs twice.

**Intent.** Match each limiter type to what should happen to it:

- New workspace-specific number (an override): send an integer, zero or greater.
- Go back to the organization's value: send `null`.
- Keep what is there: omit the type.

The last two are easy to confuse. Omitting a type preserves its override, and only `null` restores inheritance. A `null` for a type that was never overridden is harmless, as it changes nothing.

**Arguments.** In the Python SDK, the rate limit ID comes first with no keyword, followed by `workspace_id=` and `limits=`. This call on the Claude Opus 5.5 group uses all three intents:

```python
import anthropic

client = anthropic.Anthropic()

changes = [
    {"type": "requests_per_minute", "value": 2000},      # set
    {"type": "input_tokens_per_minute", "value": None},  # clear
]  # output_tokens_per_minute is unnamed, so it is unchanged

entry = client.organization.workspaces.rate_limits.update(
    "rlt_01NwFawrTvAijwqn8AjKVBPS",
    workspace_id="wrkspc_01JwQvzr7rXLA5AGx3HKfFUJ",
    limits=changes,
)
```

Python's `None` is the JSON `null`. Setting one type and clearing another on the same group needs no second request.